# Anti-pattern: mounting a read-only volume over a memory store

**The idea.** An operator runs Claude Managed Agents (beta) in self-hosted sandboxes and attaches a memory store with `access: "read_only"`. They learn that the setting has a gap. The store is safe, because the worker (the process that downloads and syncs stores) never uploads from that directory. The files on disk are less safe: `bash`, and any custom tool or MCP server served from the sandbox, can still alter them. The operator decides to mount a read-only volume at the store's path, `/mnt/memory/user-preferences`.

**Why it fails.** The worker creates each store's directory itself when it claims a session, and it fails the work item if anything already exists at that path. A mount puts a directory there, so the operator gets a failed work item in place of a protected store.

**What the host should have.** Only the parent directory is yours to create, writable by the user the worker runs as. macOS hosts follow a different preparation procedure and skip this command.

```bash
sudo mkdir -p /mnt/memory && sudo chown "$USER" /mnt/memory
```

**What to do in its place.** Close the gap in the agent's tool set:

- Disable the `bash` tool for that agent.
- Supply no custom tools that write to the sandbox's filesystem.
- Supply no MCP servers that write to it either.

The `write` and `edit` tools can stay, since they already refuse to change files in a read-only store's directory.